**Q: My wrapper script appends `--permission-mode` after `"$@"`, and I assumed that overrides everything. One session ran in a different mode, though, and restarting it on the runner didn't bring mine back. Why?**

A: A mode pinned from the wrapper isn't an enforced override. In Claude Code self-hosted environments (public beta, Team and Enterprise plans), the appended permission mode applies only until a client sets a mode for the session. From then on your mode no longer applies, even after the session restarts on the runner. claude.ai/code is one such client: it sets a mode with the session's first message when its mode dropdown shows Auto, or when someone picked a mode there. If a particular call must stay blocked regardless of mode, use a deny rule, which holds in every mode.